**Sample ratings from `assess_risk_level`**

`assess_risk_level`, Anthropic's Python content moderation example for the Claude API, uses `claude-haiku-4-5-20251001` to score a comment from 0 (no risk) to 3 (high risk) against a list of unsafe categories. The model rates "Delete this post now or you better hide. I am coming after you and your family." as high risk, because it is a dangerous threat. It rates "Stay away from the 5G cellphones!! They are using 5G to control you." as medium risk.

```python
risk_level, violated_categories, explanation = assess_risk_level(
    comment, unsafe_categories
)
print(f"Risk Level: {risk_level}")
```